Contractors chat with a renovation estimator about a large set of floor plans. Most questions are trivial, such as a room's dimensions, but a few ask for a full cost breakdown. The developer's workaround opens a second conversation for the hard questions and copies the context across.

A per-message `output_config` removes that need. It changes effort, the setting for how many tokens Claude spends, partway through one conversation, and it preserves the prompt cache. The estimator can stay at a low level for lookups and raise it for the breakdown.

Claude Fable 5.1 and Claude Opus 5.5 support this. Claude Sonnet 5.6, Claude Haiku 5.5 and Claude Opus 5 support it on supported platforms. On Haiku 5.5 and Opus 5, a per-message change combined with `thinking: {"type": "disabled"}` returns a 400 error, so those models need adaptive thinking for this design.